**My Managed Agents session ran out of budget mid-workflow. I just want to tell the agent to stop, but my message gets rejected. What's the right order?**

Change the budget first, then send the message. While a Claude Managed Agents (beta) session is `idle` with the stop reason `budget_reached`, a `user.message` gets a 400 until the budget is raised or removed. That applies whether you want the agent to stop its workflow runs (background executions of its multi-agent programs) or to continue them.

Expect a side effect: raising or removing the budget resumes the runs that the budget paused, so they can start working again before your stop request arrives. Runs that an interrupt also paused are the exception, and the budget change doesn't resume them.